`claude-sonnet-4-6` is a model ID on the Claude API, and it has to be written exactly. The variant `claude-sonnet-4.6`, with a dot in place of the last hyphen, is a typo and returns 404 Not Found. The fix is to copy exact IDs from the models documentation. Aliases are accepted as well, for example `claude-opus-5-6`.

```text
claude-sonnet-4.6   -> 404 not_found_error (typo)
claude-sonnet-4-6   -> correct ID
```